FERPA and COPPA are two of the federal overlays listed in the use-case-triage skill of Anthropic's claude-for-legal privacy-legal plugin. The skill describes FERPA as covering education records held by a school or by a service provider acting for a school, with consent requirements for disclosure and directory-information carve-outs. It describes COPPA as covering data from children under 13 collected by an operator of an online service directed to children or with actual knowledge, bringing parental consent, notice, deletion rights, and strict limits on retention and sharing.